**Mocking the Claude API's beta-header failure: which fields go where?**
*I'm building a fake server for offline tests and want a realistic body for a rejected `anthropic-beta` value.*

Return status `400` with three top-level keys: `type`, `error` and `request_id`.

```json
{
  "type": "error",
  "error": {
    "type": "invalid_request_error",
    "message": "Unexpected value(s) `invalid-beta-name` for the `anthropic-beta` header. Please consult our documentation at platform.claude.com/docs or try again without the header."
  },
  "request_id": "req_011CcnGfC9fELffo2EALu4Wd"
}
```

Two different fields are called `type`. The outer one is `"error"`, while the one nested in the `error` object is `"invalid_request_error"` and sits next to the human-readable `message`. The `request_id`, which identifies the request, belongs at the top level. The Claude API sends this shape both for an invalid beta name and for a beta that the organization can't access.